Priya, a product manager on a Max plan, keeps copying meeting notes out of Notion and pasting them into her coding sessions. She wants Notion attached to her Claude account, and she would rather start from the terminal she already has open.

Claude Code has a command for this: `claude mcp add --web`. It adds a remote MCP (Model Context Protocol) server to her claude.ai account as a connector. She gives it a name of her choice first, followed by the server's `https://` address:

```bash
claude mcp add --web notion https://mcp.notion.com/mcp
```

If an address contains a `?` or an `&`, she should wrap it in quotes so that her shell hands the whole address to the command. She must be logged in with her claude.ai account, and on Pro, Max, or Ultra she needs Claude Code v2.1.330 or later. Team and Enterprise plans need v2.1.332 or later.